**Q: Filling in a vendor-access inventory. For self-hosted Claude Managed Agents, what should go under "Anthropic's access to the server"?**

Write that there is none. Anthropic has no remote access to a self-hosted Claude Managed Agents server or to its log. It also issues none of the credentials that the server accepts and holds none of them. Each accepted credential is one that you set or created, one that your identity provider issued, or one that the server generated, such as the token given to a worker with a piece of work.

Model calls are a separate matter. The server sends them to your inference provider, which is the Claude API by default, so record that outbound traffic on a different line.